The title of a launcher version card in Claude Desktop on 3P carries extra information over SSH: it also names the host. These cards, including `Your organization's launcher started a different Claude Code version`, appear when a corporate launcher runs a Claude Code version that Claude Desktop doesn't accept. A corporate launcher is the program an organization uses to start Claude Code. Over SSH it applies to macOS and Linux hosts, reached from any device, Windows included, while sessions on a Windows host over SSH start without one.